**My image already has a Files API id. Can a message point to it?**

*I know about encoding images and about linking to them. Is there a third route in the .NET SDK for Claude?*

Yes: `FileImageSource`, which refers to an image by its Files API id. It is one of three types that the `Source` of an `ImageBlockParam` can be in the Claude API's C# SDK. The other two are `Base64ImageSource`, which carries the encoded image in `Data` along with a `MediaType` such as `MediaType.ImagePng`, and `UrlImageSource`, which carries a `Url`:

```csharp
new ImageBlockParam { Source = new Base64ImageSource { Data = imageData, MediaType = MediaType.ImagePng } },
new ImageBlockParam { Source = new UrlImageSource { Url = "https://example.com/chart.jpg" } },
```

In that snippet, `imageData` is a base64 string. Whichever source you pick, the image block goes in the message's `List<ContentBlockParam>`.